**Briefing for someone about to host Agent Battle**

*What it is.* Agent Battle is a 45-minute hands-on workshop on Claude Managed Agents from Anthropic's Code with Claude materials, in the `agent-battle/` directory of `anthropics/cwc-workshops` on GitHub. Participants configure agents that Anthropic's cloud runs against a local Minecraft bot, and the best single run counts.

*What to read first.* The facilitator runbook is `HOST.md`. A fallback path exists as well: `host.sh` is the facilitator's script for running a self-hosted event server. If you announce a new URL mid-session, participants pick it up with `git pull`, or override it with `export EVENT_URL=...`.

*How participants get help.* Two Claude Code commands come from `.claude/commands/`. `/cwc-setup` installs dependencies, starts the local Minecraft server and bot, and connects the bot to the event relay, taking about 90 seconds on a cold first run and about 25 seconds afterwards. `/cwc-fix` is for when anything breaks. Claude Code also reads `CLAUDE.md`, the workshop's troubleshooting playbook.

*An option to know about.* The `skills/` directory contains a mining skill that participants opt into, and the workshop README labels it "a lever".

*Terms.* Apache 2.0 is the license for the workshop materials. They are a demo, not maintained and not accepting contributions. Security issues go to security@anthropic.com, with no commitment to fixes or timelines. Each participant exports `MINECRAFT_EULA=accept` to indicate having read and agreed to https://www.minecraft.net/eula.